Withdrawing or replacing a tool in a Claude API conversation does not mean that the tool's beta header can be dropped. When a dated tool `type` requires a header and the tool was defined inside a system message, every subsequent request still carries that old definition as part of the history, so each one needs the header too. This persistence applies to definitions sent by value with the `inline-tools-2026-09-15` beta.